`tool_addition` and `tool_removal` are the append-only way to add or withdraw a tool in the middle of a Claude API conversation. On models with preserved thinking, such as Claude Fable 5.1, each `thinking` block's `signature` records the set of `tools` in the conversation that produced it, so changing that set invalidates the block. Using `tool_addition` or `tool_removal`, with the tool's entry left in `tools`, changes what is offered without invalidating the earlier reasoning.